The budget spreadsheet for a car-dealership sales assistant has a single cell labeled "caching cost." The assistant reuses a 100,000-token inventory and will run on Claude Opus 5.5 or Claude Sonnet 5.5.

Prompt caching on the Claude API needs separate cells, because a 1-hour write costs more than a 5-minute write and cache-read prices differ by model. List prices in USD per million tokens:

| | Claude Opus 5.5 | Claude Sonnet 5.5 |
| --- | --- | --- |
| Input | $4 | $2 |
| 5-minute write | $5 | $2.50 |
| 1-hour write | $8 | $4 |
| Cache read | $0.20 | $0.10 |
| Output | $20 | $10 |

Writing the inventory once costs $0.50 (5-minute) or $0.80 (1-hour) on Claude Opus 5.5, and $0.25 or $0.40 on Claude Sonnet 5.5. Reading it costs $0.02 and $0.01 respectively. Applying these rates to each response's `usage` fields gives the cost.